**Q: I'm pretty new to this area. Am I right that Doppel's Digital Risk Protection goes after the attacker's infrastructure itself, and doesn't only block things once they reach us?**

Yes, that matches how Doppel describes it. Digital Risk Protection is one of the defenses in Doppel, the Claude-powered social engineering defense platform, and Doppel's Claude Marketplace listing gives it three functions. Customers can see attacks as they are forming, map the attacker's infrastructure across channels, and dismantle that infrastructure at its point of origin. Defending the inbox is the job the listing assigns to a different Doppel defense, Email Security.